Raising the output token limit partway through a tool loop doesn't require managing the conversation yourself in Python. The beta tool runner of the Claude Python SDK can update a request parameter while it continues adding each assistant message and tool result on its own. The method for this, called on the runner within the loop body, is `set_messages_params()`:

```python
runner.set_messages_params(lambda params: {**params, "max_tokens": 2048})
```